To learn whether a text color stands out against its background in Claude Design, choose the color in the color picker, which reports the contrast as good or poor. That picker is one of the pop-ups in the properties panel, along with font and others; each one receives focus on opening and is dismissed with Escape. The panel itself toggles with Cmd+\ on Mac or Ctrl+\ on Windows. Opening it this way places focus inside, and closing it sends focus to the top bar's "Properties" button.